After a conference ends, Mateo clears out the notes that his event-planning agent kept about room bookings. He does not care what a note says now or whether it changed an hour ago: it has to go. He wonders whether he must first work out a checksum of each note's content, as a colleague's script does.

He doesn't need one. On the Delete a Memory endpoint of the Claude API on Amazon Bedrock (beta), the `expected_content_sha256` query parameter is optional, and a request that omits it deletes the memory unconditionally:

```
DELETE /anthropic/v1/memory_stores/{memory_store_id}/memories/{memory_id}
```

The colleague's script sends `expected_content_sha256` because it wants a delete only when the memory's current `content_sha256` equals a known value. Mateo's plain request makes no such comparison, so it also removes a memory whose content differs from what he last read. The memory's versions are not deleted along with it.